A developer who has chatted with Claude Fable 5.2 on claude.ai, or in one of the Claude apps, may wonder what the model is told on those surfaces. Anthropic makes that text public. It is the system prompt that Claude Fable 5.2 uses on claude.ai and the Claude apps, and it is published among the release notes of the Claude Platform documentation.